A developer of an invoicing tool for freelancers finished the server work that lets newcomers register while adding the tool's connector in Claude. After deploying, she adds the connector from its listing and sees no prompt to create an account.

She is looking for sign-up from your connector, part of signing in with Claude, which is in beta. With it, Claude shows a dialog box offering **Continue with Claude** to people who add the connector. Deploying code does not activate it. The dialog box remains off for a listing until the developer asks Anthropic to turn it on, and Anthropic reviews the connector first.

Her next steps are to try the flow on the connector's test page on claude.ai, where the dialog box appears at each click of **Connect** or **Test again**, and then to request the review from the Claude Console.